The NOS connector's listing in the Claude marketplace is written in both English and Dutch. Its tagline carries both languages on one line: "View the latest news - Bekijk het laatste nieuws". The description below the tagline is also given twice, first in English, opening with "Stay up to date with the NOS connector in Claude.", and then in Dutch, opening with "Blijf bij via de connector van NOS in Claude."